All earlier thinking in a running Claude conversation becomes invalid once a file or stored memory is pulled out of `system` or the opening message, because replayed thinking depends on the conversation before it being unchanged. Supplying untrusted text through a `tool_result` from the beginning of new conversations means nothing has to be moved later. On the Claude API the failure was seen as a 400 when `prefix_mismatch_behavior` was set to `"error"`.